"Do we need the long version?" asks the lead of a team shipping a subtitle-generation app to paying filmmakers. Their demo uses a short event loop, and one of their tools processes a feature film for about eight minutes.

For Claude Managed Agents in TypeScript, Anthropic provides both a simple streaming loop and a fuller reference custom tool loop for tools that the client runs itself. A client that real users depend on should start from the reference loop if either of two conditions holds:

- a tool call can need approval, or
- a tool call can take over 325 seconds.

Eight minutes is 480 seconds, so the subtitle app qualifies even if nothing ever needs sign-off. The reference loop can reconnect or restart, answers calls side by side and retries failed sends. It requires `@anthropic-ai/sdk` 1.19.0 or later, and its tools must be safe to repeat.